How people develop AI collaboration skills, how they verify Claude's output, how students bring Claude into academic work, and how faculty use it are each covered by a separate report. In that order, the reports are "The AI Fluency Index", "How people check Claude's work", "How university students use Claude", and "How educators use Claude". These four Anthropic Education Reports appear in "Collaborating with AI" on Claude Academy.